**Who uses Fibery, and for what**

Fibery, a modular work platform with a plugin in the Claude marketplace, names four kinds of organizations as its users in that listing: startups, agencies, enterprises and non-profits. According to the listing, they use it for a range of work that runs from product roadmaps and customer feedback to sales CRM, hiring, OKRs and client projects. These user groups and uses are Fibery's own description of its platform.